**Choosing the script field for an MCP server's secret**

The kind of secret an MCP server needs decides where its script's path goes in the Enterprise Admin Console for Claude Desktop 3P. Environment variables for a local MCP server come from the script in **Environment helper script**. A confidential OAuth client secret comes from the one in **Client secret helper script**. A header for a managed MCP server comes from the one in **Headers helper script**. When writing any of these scripts, check what it should output against the `managedMcpServers` schema.